**Sandbox auto-allow and env var prefixes**

Sandbox auto-allow, which lets a command run without a permission prompt, was improved in Claude Code 2.1.292 on October 6, 2026. An interpreter command that starts with an environment variable prefix was changed to run unprompted, provided strict sandbox mode is set in user settings, managed settings or `--settings` settings. An example of such a command:

```
FOO=bar python3 app.py
```